A solutions architect is deciding whether to run every job on one model or reserve a stronger one for difficult cases. Athena Intelligence, a startup whose autonomous agent handles enterprise knowledge work, offers a working example of a split. At the time of Anthropic's case study on the company, Claude Sonnet 4.5 handled the bulk of Athena's autonomous workflows. Claude Opus 4.6 took on the harder problems, and the case study names three: multi-entity financial modeling, deep legal research across large document sets, and compliance workflows that require high precision. The division describes Athena's setup when the case study was written. The same study notes that Athena adopts a new model version through a config update.